**Where do I put a custom Skill for Claude Code? I've got one that's just for me and another tied to a particular project.**

Claude Code has a location for each. A custom Agent Skill there is a directory containing a `SKILL.md` file, and its path determines the scope. Put your personal one in `~/.claude/skills/`, under your home directory. Put the project one in `.claude/skills/`. No API upload is involved, because Claude Code Skills are filesystem-based and Claude discovers them automatically. There's also a third way to get a Skill to other people: Skills can be shared through Claude Code plugins. None of these makes the Skill available on claude.ai or the Claude API, which need separate uploads.